A data-analysis service built on Claude Managed Agents starts a new session for each uploaded spreadsheet, and its dashboard keeps polling to retrieve session status. The developer sized the whole system against the organization's Messages API limits and wonders whether those numbers apply.

They don't. Claude Managed Agents endpoints have their own per-organization rate limits, separate from the Messages API limits:

| Operation | Limit |
| --- | --- |
| Create endpoints, such as agents, sessions, and environments | 300 requests per minute |
| Read endpoints, such as retrieve, list, and stream | 1,200 requests per minute |

The service should pace its create calls to stay within 300 a minute across the organization. The dashboard's retrieve, list, and stream calls fall under the read limit, so its polling interval needs to keep those within 1,200 a minute.